Polling the Compliance API means your system repeatedly asks for data. A Claude Enterprise organization that prefers transcripts pushed to it in real time has another option through Inference hooks, the Enterprise-only feature in which Anthropic calls an HTTPS service you host. Have that service return `{"action": "allow"}` unconditionally and persist each frame it is sent. The resulting always-allow server captures transcripts by push instead of by poll.